**Q: While working inside one MCP-served skill, my host reads a subdirectory file that turns out to be another SKILL.md with its own frontmatter. Should it apply that frontmatter?**

No. Under SEP-2640, the Model Context Protocol (MCP) Skills Extension proposal (created 2026-04-23, Final), that file belongs to a nested skill, a skill located in a descendant directory of another one. Seen from the enclosing skill, the nested skill's directory and files are ordinary supporting files, and reading them is ordinary reading.

A nested `SKILL.md` read this way is just markdown, and hosts MUST NOT act on its frontmatter. Giving effect to that frontmatter counts as activating the nested skill, which is a separate step that needs fresh, explicit consent from the user.